# Decision guide: delete, archive or neither in the Anthropic Python SDK

The method for retiring a resource in the Anthropic Python SDK depends on the resource. In the calls below, `client` is the SDK client.

**Use `delete` for user profiles, external keys and invites.** Each sends an HTTP DELETE and returns its own response type.

| Call | Path | Returns |
|---|---|---|
| `client.user_profiles.delete(user_profile_id)` | /v1/user_profiles/{user_profile_id} | `DeletedUserProfile` |
| `client.organization.external_keys.delete(external_key_id)` | /v1/organizations/external_keys/{external_key_id} | `ExternalKeyDeleteResponse` |
| `client.organization.invites.delete(invite_id)` | /v1/organizations/invites/{invite_id} | `InviteDeleteResponse` |

**Use `archive` for federation issuers, federation rules and service accounts.** None of the three has a listed `delete`. The calls are `client.organization.federation.issuers.archive(federation_issuer_id)`, `client.organization.federation.rules.archive(federation_rule_id)` and `client.organization.service_accounts.archive(service_account_id)`. Each is a POST to the resource's ID path followed by `/archive`, and each hands back the resource's own type: `FederationIssuer`, `FederationRule` or `ServiceAccount`.

**Expect neither for API keys.** `client.organization.api_keys` lists only `retrieve(api_key_id)`, `update(api_key_id, **params)` and `list(**params)`, where `**params` are keyword arguments. It has no listed create, delete or archive method.

**To see what exists first,** call `list(**params)`, and note that the page type varies. User profiles (GET /v1/user_profiles) come back as `SyncPageCursor[UserProfile]` and external keys (GET /v1/organizations/external_keys) as `SyncPageCursor[ExternalKey]`. Invites arrive as `SyncPage[OrganizationInvite]` and API keys as `SyncPage[APIKey]`.

**If the goal is a change and not a removal,** external keys and API keys both offer `update`, sent as a POST to the ID path. Invites have no listed `update`.